An administrator relies on roaming profiles to carry user settings across non-persistent Windows virtual desktops, and he assumes that they'll take care of Claude Desktop too. They won't by default, because roaming profiles exclude `%LOCALAPPDATA%`, and the folders that have to survive are under it.

He adds a profile container, or another tool that persists `%LOCALAPPDATA%`, and verifies that it keeps all three of these folders under that location:

```text
Claude-Data
Claude-3p
Packages\Claude_pzs8sxrjxfjjc
```

Persisting only one or two of them doesn't meet the requirement. If his tool is FSLogix, he checks what FSLogix keeps. When the folders go missing, users lose Claude Desktop's data each time that they sign in to Windows.